**When a gateway relabels the Bedrock stream as `text/event-stream`**

Some gateway integrations re-emit Amazon Bedrock's stream as server-sent events and change `Content-Type` to `text/event-stream`. Claude Code refuses a streaming response whose header was rewritten to this or any other value, since Bedrock sends `application/vnd.amazon.eventstream`. In the resulting message you will find the header value that arrived and the variable name `CLAUDE_CODE_DISABLE_BEDROCK_CONTENT_TYPE_GUARD`. Its opening words are `Bedrock streaming response has content-type`.